**`dataset.json` and `run_eval`**

`dataset.json` is the file that holds the test cases for the Python evaluation pipeline in the Claude Academy course "Building with the Claude API". Running the pipeline takes two steps: open the file and parse it with `json.load`, then pass the parsed dataset to `run_eval`. The `run_eval` function runs each test case through Claude, scores it, and returns all results in a list.

```python
import json

with open("dataset.json", "r") as f:
    dataset = json.load(f)

results = run_eval(dataset)
```